Diego's music-lesson app for Windows lets the Zoom Video SDK draw each participant directly into a window. A teacher now asks for a sepia filter and for lessons saved in the school's own file format. Diego looks for a way to get at the pixels and finds none.

The Zoom plugin's Windows Video SDK guide, in Anthropic's knowledge-work-plugins repository, explains why. His app uses the Canvas API, the SDK-rendered path, and the guide's comparison marks it "No" for frame access, custom effects, AI processing and recording. The Raw Data Pipe, the self-rendered path, is marked "Yes" for all four, and its frames arrive in YUV420. Both of the teacher's requests, the filter and the recording, therefore require Diego to subscribe through the Raw Data Pipe.